**Q: What's the most we can spend on the Claude API in a month? Finance wants actual numbers.**

It depends on your usage tier, the level that defines your organization's limits. The Start, Build and Scale tiers each carry a monthly spend cap, which is the maximum that the organization can spend on the Claude API in a calendar month.

| Usage tier | Monthly spend cap |
| --- | --- |
| Start | $500 USD |
| Build | $1,000 USD |
| Scale | $200,000 USD |

An organization on Build, for example, can spend up to $1,000 USD in the month before usage pauses. The Custom tier has no monthly spend cap. Your own organization's cap appears under Spend limits in the Claude Console, at `platform.claude.com/spending/spend-limits`.